**Turning on context editing from C#: how do I send the beta header?**

*The feature calls for `anthropic-beta` with `context-management-2025-06-27`. I was about to go hunting for a way to add HTTP headers.*

The Anthropic C# SDK has a request property for this. For any Claude API feature behind an `anthropic-beta` header, set `Betas = ["<beta-flag>"]` on the `MessageCreateParams` from `Anthropic.Models.Beta.Messages` and send it through `client.Beta.Messages.Create(...)`. Context editing, which is a beta feature, looks like this:

```csharp
using Anthropic;
using Anthropic.Models.Beta.Messages;

AnthropicClient client = new();

var response = await client.Beta.Messages.Create(new MessageCreateParams
{
    Model = "claude-opus-5-6",
    MaxTokens = 4096,
    Betas = ["context-management-2025-06-27"],
    ContextManagement = new BetaContextManagementConfig
    {
        Edits = [new BetaClearToolUses20250919Edit { Keep = new BetaToolUsesKeep(3) }]
    },
    Messages = [ new BetaUserMessageParam { Content = "Hello, Claude" } ],
});
```

Other beta features follow the same pattern with their own flag in `Betas`.